The charter of the Model Context Protocol (MCP) Governance Working Group is a v0.1 document, and it is expected to be revised as the group coalesces. Its success criteria are deliberately conservative for this version and may change as well. The charter's Changelog, a table of dates and changes, tracks revisions to the criteria and records all amendments to the charter.